Omar, a solutions consultant, is handing in his work from the StockPilot workshop, in which attendees decompose an inventory agent using Skills, code execution and one subagent on Claude Managed Agents. Claude asks how he handled the subagent in cycle 3, and he wants to know which answers are expected.

The submit-solution skill in the GitHub repository anthropics/cwc-workshops lists four choices for that question: `callable_agents`, `spawn_subagent`, `inline`, or something else. A design that fits none of the three named approaches is therefore still a valid answer. Omar's reply appears again in the commit message and in the pull request body, whose template has this line:

```markdown
- Subagent approach: <callable_agents | spawn_subagent | inline | other>
```

Facilitators use the pull request to see which approaches attendees took.